# The one-hour prompt cache TTL as a Claude Code default

The one-hour TTL keeps a cached prompt prefix warm through longer idle breaks than the five-minute TTL. Claude Code requests it by default in just one billing situation: a Claude subscription that is still within the plan's included usage. In that case the main conversation gets the hour, and so does a small set of helper requests that Anthropic controls server-side. Remaining requests, subagents and compaction among them, get five minutes. These defaults hold only until you choose a TTL yourself.